**I'm pretty new to Claude Code plugins. I ended up with two that have identical names from separate marketplaces, and I can't tell which one is actually running its hooks. Where do I look?**

Run `/plugin` inside your Claude Code session and open the **Errors** tab. When two enabled plugins share a manifest name, only one of them holds the name and gets its hooks run. The tab carries a note for the copy whose hooks were left out, and that note names the copy holding the name. You can read the same note in the details of the left-out plugin. Check your version if nothing shows up: the note requires Claude Code v2.1.296 or later.